With `accumulate()`, a stream in the Claude API Rust SDK does two jobs. It yields events that carry incremental text, and it assembles the final message as well. One streamed request therefore supplies both forms of the reply. The method has to be called before `.await`.

```rust
let mut stream = client.messages().create_stream(params).accumulate().await?;
while let Some(event) = stream.try_next().await? {
    if let Some(text) = event.text_delta() {
        print!("{text}");
    }
}
let message = stream.final_message().await?;
```